**What permissions do Claude Desktop's preinstalled SSH programs need? I'd like to make our ops group able to update them and symlink to a shared copy.**

Both ideas break the conditions for `/usr/libexec/claude-desktop-ssh`, where Claude Desktop runs the preinstalled remote server and Claude Code on Linux SSH hosts. Root must own both files and every parent folder, and no group or other account may write to any of them. SSH users need to be able to enter the folders and to read and run both files.

Each program must be a regular file with no setuid bit, no setgid bit and no file capabilities. Neither the folder nor anything inside it may be a symbolic link. Claude Desktop doesn't find every fault, so check these points yourself.